Hana maintains a property-management app on Postgres and planned to hand-write a table and insert code so that her tenant-questions agent keeps its conversations there. The Claude Agent SDK for TypeScript has a reference adapter that already does it: `PostgresSessionStore`, backed by `pg`. She copies it from `examples/session-stores/postgres`, as it's unpublished reference code that isn't maintained for production. The constructor takes a pool, and `ensureSchema()` runs an idempotent `CREATE TABLE IF NOT EXISTS`, so calling it again is safe. She calls it before passing the store to `query()`:

```typescript
import { Pool } from 'pg'
import { query } from '@anthropic-ai/claude-agent-sdk'
import { PostgresSessionStore } from './PostgresSessionStore.js'

const pool = new Pool({ connectionString: process.env.DATABASE_URL })
const store = new PostgresSessionStore({ pool })
await store.ensureSchema()

for await (const message of query({
  prompt: 'Hello!',
  options: { sessionStore: store },
})) {
  // ...
}
```

The pool should be sized for expected concurrent sessions and not shared with request-handler code that holds connections.